**Observability Agent: extra prerequisites**

The Observability Agent, recipe 02 of the Claude Agent SDK recipes in Anthropic's claude-cookbooks repository, has two requirements beyond the general setup. The first is a GitHub Personal Access Token of the "Fine-grained" type, created with the default options (public repos, no account permissions) and added to the `.env` file:

```
GITHUB_TOKEN="<token>"
```

The second is that Docker must be running on the machine.